**Letting only some people connect Microsoft 365 to Claude**

Suppose only one team in a tenant should be able to sign in to Microsoft 365 through Claude. The restriction is made at entra.microsoft.com on two enterprise applications, M365 MCP Server for Claude and M365 MCP Client for Claude. In each one, go to Properties and switch "Assignment required?" to "Yes," then list the team's users or groups under Users and groups. Changing just one application isn't enough, since the two must allow the same people.